**Troubleshooting: compaction is enabled on the Claude API, but cost does not fall**

*Symptom.* An agent loop sends the compaction edit with every request, yet cost per task matches the figure from before the change.

*Check the request first.* Compaction is a beta context-management edit. The Claude Cookbook's cost-optimization guide (August 9, 2026) enabled it in the Anthropic Python SDK through the beta client, with two beta flags. Here `SONNET` holds the Sonnet model ID, and `system`, `TOOLS` and `messages` belong to the agent:

```python
r = client.beta.messages.create(
    model=SONNET,
    max_tokens=4096,
    system=system,
    tools=TOOLS,
    messages=messages,
    betas=["context-management-2025-06-27", "compact-2026-01-12"],
    context_management={"edits": [{"type": "compact_20260112"}]},
)
```

*Likely cause.* The conversation is too small. Compaction has a 50K trigger floor. The guide's claims-adjudication loop peaked at about 15K, so the edit armed but never fired. Cost came in at $0.0505 and $0.0502 per task in two trials, against about $0.050 without the edit.

*Related symptom.* Context editing, which uses the edits `clear_tool_uses_20250919` and `clear_thinking_20251015` to clear earlier tool uses and thinking, saved nothing in the same loop. The longest task was six turns of small JSON results. That size never reached the tool-clearing trigger, and six turns carried too little prior thinking for thinking clearing to matter. The two trials cost $0.0500 and $0.0497 per task.

*Resolution.* Compare the loop's peak context with the trigger before expecting savings. Context editing and compaction are most effective in conversations that outgrow the context window. A short loop that stays well under the triggers needs a different cost lever.